**Questions and answers on credentials and hardening in an MCP tunnel deployment**

These answers concern MCP tunnels on Claude Platform, a research preview feature, deployed with Docker Compose.

*Where does the tunnel token come from?* With programmatic access, the setup component saves it, and `export TUNNEL_TOKEN=$(sudo cat data/tunnel-token)` loads it before `docker compose up -d`. In the manual flow, you click the eye icon next to **Token** on the tunnel detail page in the Claude Console and export the copied value under the same name.

*Must the setup credential be revoked afterward?* No. The setup component uses Workload Identity Federation, whose tokens expire automatically, after 1 hour by default.

*What limits the privileges of the running containers?* In the manual reference compose file, both `cloudflared` and `mcp-proxy` use images pinned by SHA-256 digest and set `user: "65532:65532"`, `read_only: true`, `no-new-privileges:true` and `cap_drop` of `ALL`.

*How are restarts, shutdown and logs handled?* Both services set `restart: unless-stopped` and `stop_grace_period: 30s`. Logs rotate according to `max-size: "10m"` and `max-file: "3"`.

*Why does the proxy have certificates if port 8080 is plain WebSocket?* They serve the inner TLS handshake, which happens within the WebSocket stream. Anthropic validates that handshake against the tunnel's registered certificate authority. The server certificate's Subject Alternative Name has to include `*.<tunnel-domain>`.